`fill_pdf_form_with_annotations.py` carries out Step 4, the last step of the non-fillable form workflow in the research-agent PDF skill (anthropics/claude-agent-sdk-demos repository). It creates the filled-out PDF by adding annotations based on the information in `fields.json`, the file of form fields, bounding boxes and entry text. The script takes the input PDF path, the path to `fields.json` and the output PDF path, and it is run from the directory that contains FORMS.md.

```
python scripts/fill_pdf_form_with_annotations.py <input_pdf_path> <path_to_fields.json> <output_pdf_path>
```